**Deleting a Claude memory store from Google Cloud: what's the request?**

On Google Cloud (Anthropic managed), send this beta request:

```bash
curl https://claude.googleapis.com/v1/projects/$ANTHROPIC_GOOGLE_CLOUD_PROJECT/locations/global/workspaces/$ANTHROPIC_GOOGLE_CLOUD_WORKSPACE_ID/invoke/v1/memory_stores/$MEMORY_STORE_ID \
    -X DELETE \
    -H 'anthropic-version: 2026-10-21' \
    -H 'anthropic-beta: agent-memory-2026-07-22' \
    -H "Authorization: Bearer $(gcloud auth application-default print-access-token)"
```

The host is `claude.googleapis.com`. The URL path carries your Google Cloud project, the `global` location and your workspace ID, followed by `/invoke/v1/memory_stores/` and the store's `memstore_...` ID. The bearer token comes from `gcloud auth application-default print-access-token`, which the shell runs inline.

Running this command is irreversible. The memory store is deleted together with all its memories and memory versions.